A novelist's continuity checker slices a fantasy trilogy of about 450,000 tokens into three pieces, sends each to Claude Haiku 4.5 on Azure, and stitches the findings together. Contradictions between books are what the developer wants to catch, so one request holding the whole text would suit the job better.

The limit comes from the model. On Claude in Microsoft Foundry, the context window is 200k tokens for exactly two models: Claude Haiku 4.5 and the deprecated Claude Opus 4.5. All other available models have a 1M-token window.

Deploying one of those others lets the trilogy fit without slicing. Claude Haiku 5.5 (`claude-haiku-5-5`) and Claude Sonnet 5.6 (`claude-sonnet-5-6`) both have the 1M window on Foundry and come in both hosting options. The developer then sends the new deployment's name in `model`.